Helen leads a museum's development office. Her executive assistant drafts donor letters under her name, guessing at her phrasing from old mail. Meanwhile two curators have seen how well Claude's drafts match Helen's style and have asked to borrow her setup.

Helen's drafts come from /my-voice, a skill she built in Claude Cowork that holds a profile of how she writes. It is personal by design, so the two requests get different answers.

The curators can build their own the same way, starting from the prompt "Read my sent messages and tell me about my tone and writing style." Their profiles then reflect their own writing. The assistant writes on Helen's behalf, which is the case where sharing makes sense: the owner can share their version with an EA (executive assistant) or a comms partner who drafts for them.